**We want Claude to fill in and submit forms on a web app, and the app renders everything with JavaScript. Which Claude tool should we be looking at?**

Use the browser use tool (`browser_toolset_20260801`) in the Claude API. Two situations call for it, and your project matches both. The first is a task that stays inside webpages and involves acting on them, as filling in and submitting a form does. The second is pages that build their content with JavaScript. With this tool, your application runs a browser and executes the actions that Claude requests, while Claude works from the page's structure (accessibility tree, elements, forms, tabs) as well as from screenshots and viewport coordinates.